**Which models' reasoning survives a move to Claude Opus 5.6?**

If a Messages API conversation began on another model and you want its earlier reasoning kept, check where it started. Claude Haiku 5.5, Claude Sonnet 5.6, Claude Opus 5.5 and earlier models of those three classes all produce reasoning that Claude Opus 5.6 can use. From Claude Mythos and Claude Fable, the only versions that work are Claude Mythos 5.2 and Claude Fable 5.2. The reasoning travels in thinking blocks, and the API drops the ones Claude Opus 5.6 can't read.